**Q: We're comparing deals in one disease area. Am I right that Maven Bio lets me narrow deal data down by indication?**

Yes. Deal benchmarking is one of the capabilities in Maven Bio's Claude marketplace listing, which describes it as "Public-company financials, financing rounds, and BD deals filterable by indication." The connector thus provides three kinds of data for this work: financials, financing rounds and BD (business development) deals. The financials that the listing names are those of public companies. For a comparison within one disease area, the indication filter is the relevant feature. The connector's tool list includes get_financials, get_financings and get_deals.